Birdwatchers dictate sightings into a field app, and a Python backend asks Claude Opus 5.6 for species, count and location as JSON. The backend grabs the first chunk of text in the reply, and now and then that chunk breaks off after an opening brace and half a species name.

The backend uses structured outputs, which shape the response to a JSON schema. A response from Claude Opus 5.6 can contain more than one `text` block, and an earlier block can hold unfinished JSON. The JSON output should be read from the last `text` block, and used only when the stop reason is `end_turn`.

Switching to the SDK helper doesn't remove the need for error handling. In Python and TypeScript, `client.messages.parse()` can raise a JSON error, so the call belongs inside code that catches parse errors.